**Q: Where do the equity and debt costs come from in the DCF guidance of Anthropic's initiating-coverage skill?**

The skill's valuation reference, in the equity-research plugin of Anthropic's financial-services repository, gives two formulas, the first using CAPM (the capital asset pricing model):

```
Cost of Equity = Risk-Free Rate + Beta × Equity Risk Premium
Cost of Debt = Risk-Free Rate + Credit Spread
```

The risk-free rate is the 10-year Treasury yield. Beta comes from a regression of stock returns against the market, or from a comparable beta. The equity risk premium has a historical average of about 5-6%. For debt, use the company's current borrowing rate or the rate implied from its bonds, and adjust for credit rating if no bonds are outstanding.